**Q: Plenty of room left on our standard Claude rate limit, but fast mode calls come back with 429. How can both be true?**

They are two different limits. Fast mode, enabled with `speed: "fast"` on a Messages API request, has a dedicated rate limit that is separate from the standard ones, so spare standard capacity says nothing about your fast mode capacity.

When you exceed the fast mode rate limit, the API returns a `429` error with a `retry-after` header. That header tells you when capacity is available, so read it before sending the request again. Fast mode's ramp limits can also produce a `429` after a sharp rise in usage.

If you call Claude through Claude Models on Google Cloud (Google managed), Google Cloud manages rate limits and quotas there.